**Q: A colleague says I should make Claude write out its approach before it runs a complicated financial analysis. That sounds like an extra step. When is it worth doing?**

Your colleague is right about complex work. Such analyses involve multiple steps, data sources and assumptions, and having Claude outline the approach first lets you catch potential issues before time is spent on calculations. A clear plan also aligns your expectations with what Claude intends to do.

The payoff is greatest for valuations, modeling and multi-company comparisons, because methodology choices significantly affect the results in those cases. When you start one of them, ask Claude for a plan and tell it to let you review that plan before it proceeds.